**One path or several?**

*Citations data handling eligibility: all Claude API routes? Or specific ones?*

A specific one. The data handling eligibility of Claude's citations feature names a single applicable endpoint, `/v1/messages`, which is the Messages API. That is also the API where you request citations, the references from Claude's answer to supporting passages, by setting `"citations": {"enabled": true}` on a document block.

Two statuses go with that endpoint. For zero data retention, citations are eligible, though restrictions apply to Covered Models. For HIPAA, citations are eligible. No other path appears among the applicable endpoints, so don't treat the eligibility of citations as a statement about other routes of the Claude API.